**Newbie question: with `effort` set to `high` and a task budget on top, which setting decides how much Claude thinks?**

Both play a part, in different ways. Effort sets how deeply Claude reasons about each step, so it tunes depth. The task budget (beta on the Messages API, header `task-budgets-2026-03-13`) sets how much total work Claude does across the agentic loop, so it tunes breadth. They are complementary and sit side by side in `output_config`, as in this Python example:

```python
output_config = {
    "effort": "high",
    "task_budget": {"type": "tokens", "total": 64000},
}
```

Thinking tokens are included in the budget count. On a supported model such as Claude Opus 5.6, adaptive thinking, where Claude determines when and how much to think, therefore scales down as the budget depletes.